Choosing a model for an agent that should pace itself against a token countdown narrows the options to a fixed list. From the Mythos line it includes claude-mythos-preview, claude-mythos-5, claude-mythos-5-1, and claude-mythos-5-2. Fable contributes claude-fable-5, claude-fable-5-1, and claude-fable-5-2. Haiku offers claude-haiku-5-5, and Sonnet offers claude-sonnet-5-5 and claude-sonnet-5-6. The Opus entries are claude-opus-5-6, claude-opus-5-5, claude-opus-5, claude-opus-4-8, and claude-opus-4-7. These are the models that support task budgets, a beta feature of Claude Platform (header `task-budgets-2026-03-13`).